When a member's role has Efficient mode on, that member won't find the automatic routing option in the unified Claude model picker. A similar conflict exists at the organization level, where only one of the two features can be on for everyone. The fix is to switch Efficient mode off and save before enabling Auto, the model router that is in beta for Enterprise plan organizations.